**Q: All the overhead numbers for the computer and browser toolsets say "about." How do I get a real figure for my setup?**

There are two ways on the Claude API, one after the request and one before it. Once a request that declares `computer_toolset_20260801` or `browser_toolset_20260801` has run, the `usage` object in the response reports the exact count for that request. Before sending, the token counting endpoint gives you an estimate. The round figures, about 4,500 input tokens for the computer use toolset and about 6,600 for the browser use toolset, assume default members and vary by model. If you have disabled members with `configs`, estimate with token counting and confirm against `usage`.